After a construction firm switched its self-hosted Claude Managed Agents server to identify site managers by badge number, the materials-ordering service stopped seeing who was behind each agent's call.

The switch set `subject_claim`, the claim that identifies the caller, to something other than `sub` or `oid`. In that case only, the `stable_subject` field of the `auth.issuers` entry applies. With its default, `false`, agent tokens (the tokens the server signs when agent identity is on) omit the `actor_sub` and `actor_iss` claims.

```yaml
auth:
  issuers:
    - name: site-staff
      issuer_url: https://login.example.com
      audiences: [site-agents]
      subject_claim: badge_number
      stable_subject: true
      roles:
        - group: site-managers
          role: user
```

Setting `true` confirms two things about the identity provider: it never changes a person's value of that claim, and it never gives that value to someone else. The server doesn't check either. If the firm reissues old badge numbers, `stable_subject` must stay `false`.